**Our job queue sometimes runs a task twice**

*Safety Case responses go out from a worker with at-least-once delivery. I'm told responses are final, so will a duplicate run break something?*

Not if both runs send the same response. In the beta Safety Cases API, repeating a response that you already sent returns 200 and changes nothing, so retrying is safe.

What matters is that the content stays the same between runs. Store the decided `determination`, `policy_categories` and any `verdicts` in the queued task, and resend exactly those. If a later run builds a different valid response, the Safety Case is already closed by the first one, and the API returns a 400 error with `error.details.error_code` set to `case_closed`. Anthropic counts the first response.